A museum's developer rewrote two paragraphs of the prompt for an exhibit-label drafting agent on Claude Managed Agents. She wants to check what the edit will touch, then push it. The `ant` CLI has a command for each step:

```sh
ant apply --dry-run -v agents/labels.md environments/museum.yaml
ant apply agents/labels.md environments/museum.yaml
```

The first prints the full plan, every field included, and changes nothing. The second asks before acting; it created the resources originally, and running it again after any edit updates them.

Where no terminal exists, as in a coding agent's shell, the second command only prints the plan and exits. It applies there only with `--yes`. That flag represents the user's approval, so a coding agent should show her the dry-run plan and add `--yes` once she says to go ahead.